**"Connect your mailbox" in Claude for Outlook**

"Connect your mailbox" appears on the setup screen of the Claude for Outlook add-in when Claude has not yet connected to your mailbox, which it uses for search, triage, and calendar. Select "Connect mailbox", then go through the steps that Microsoft presents. Microsoft may say that an admin must approve. In that case, select "Copy link for your admin" and send that link to your Microsoft 365 administrator.